When nobody is present to review a paused tool call in Claude Managed Agents (beta), the answer should be a denial. That policy lives in a function the developer supplies, which otherwise prompts a person or applies the application's own rule. A Python stream loop calls it for tool-use events evaluated as `"ask"`, sends the decision, and records the ID as confirmed for the session:

```python
# for each tool-use event; confirmed is a set of IDs
if event.evaluated_permission == "ask" and event.id not in confirmed:
    confirmation = {
        "type": "user.tool_confirmation",
        "tool_use_id": event.id,
        "result": "allow" if approve(event) else "deny",
    }
    client.beta.sessions.events.send(session.id, events=[confirmation])
    confirmed.add(event.id)
```

Here that function is named `approve()`.